**Why `.ps1` scripts run from Claude Code on a Restricted Windows install**

On a Windows machine whose execution policy is still the default Restricted, `.ps1` scripts and module imports work when Claude Code runs them. The reason is a process-scope bypass that Claude Code applies out of the box to the PowerShell processes behind tool calls, hooks, and status line commands. Group Policy stays in control, since the `MachinePolicy` and `UserPolicy` scopes are never overridden by a process-scope bypass. The argument responsible for this default behavior is `-ExecutionPolicy Bypass`.